Seven required charts present valuation in an equity research report built with Anthropic's initiating-coverage skill. The discounted cash flow (DCF) work gets a sensitivity heatmap (28) and a valuation waterfall (29). Comparable companies appear in a trading comps scatter plot (30) and a peer multiples comparison (31). A valuation football field (32), price target scenarios (33) and historical valuation multiples (34) finish the set. They are listed in `chart_index.txt`, the chart index that Task 4 of this skill in the financial-services repository's equity-research plugin writes.